A network architect routes the company's Google connectors through an in-house gateway, and he needs to know whether Claude can still attach files to emails and upload to Drive that way. In Claude Desktop on 3P, it can. Claude sends files to Google's Gmail and Drive servers behind an organization's own gateway on one condition: the gateway must pass on the names and descriptions of Google's tools.

So he checks that his gateway forwards each tool's name and description from Google's servers. The rest of the setup is the same as for a direct connection. The server needs an entry in `managedMcpServers`, the list of MCP servers deployed to devices, and `mcpFileUploadsEnabled`, which is off by default, must be `true`. Sending files to Gmail and Drive needs Claude Desktop 20.10192.0 or later.